Lower spend on the Claude API does not always come from moving to a cheaper tier. When the model in use trails the current model of the same tier by one or two generations, editing the model string to the newer release may be the least expensive lever. Running that newer model with reduced effort was frequently the cheapest upgrade path in runs that Anthropic published, although the direction is not guaranteed. For such workloads the rule is to check for an upgrade before a step-down, and to confirm the result by measurement.